Testing is the final step in adding a breakout, an agent scenario for attendees, to Anthropic's agent-sdk-workshop repository. The author launches the breakout, runs through all of its test prompts and checks that the starting config works. Then the author follows the "what to tinker with" suggestions from the breakout's README to see whether the agent gets better. An author who can't improve on the starting config should expect that attendees can't either. Iteration continues until a clear path leads from "okay output" to "good output."